**Self-test: reading the state of a hill-climb**

The questions below concern the `/claude-api hillclimb` loop, in which a Claude-powered app is changed and re-scored on a fixed eval over several rounds.

**1. A colleague joins after round 5 on a machine without the full report viewer. What should they open?**
They open `narrative.md`. It gives the state of play in one screen, and the status table at its top is the per-round record, kept on disk even for headless runs. Where the full viewer exists, its NARRATIVE panel renders the same file. A resumed session relies on it in the same way.

**2. Which columns will they find in the table?**
There are nine: round, change (one line), test, train, s/turn, out toks, tool calls, `$/run` and spend. The first row, round 0, is the baseline.

**3. A tool-calls cell reads `4.2 (1.4×) (up)`. What do the parts mean?**
The round's value is 4.2, and `1.4×` is its ratio to the baseline value. Ratios accompany out toks, tool calls and `$/run` in rows after the baseline. Markers such as `(up)` and `(down)` appear in some cells only.

**4. The paragraph below the table says only "v3 is best." What is missing?**
It lacks the reason, stated in terms of what was changed. An adequate version reads: "v4 has the best recall, but v3's prompt tightening traded a little recall for precision and nets the higher overall score". That sentence names an edit, the trade it made and the net result.